When the Claude API answers HTTP 429 (rate limit) or HTTP 529 (overloaded), an Apple app can fall back to `SystemLanguageModel` for the turn, hold the request in a queue, or show a retry control. Claude for Foundation Models, a beta Swift package, reports both statuses as Apple's `LanguageModelError.rateLimited`. Exceeding the configured timeout is reported separately, as `.timeout`.